**`claude_in_slack_session_retention_days`**

In the Claude Compliance API's effective organization settings (`GET /v1/compliance/organizations/{organization_id}/settings`), `claude_in_slack_session_retention_days` is an Integer setting about Claude Tag, which is used from a connected workspace such as Slack. It gives the number of days without activity after which Claude Tag sessions can be deleted, and it holds even while Claude Tag is off. Some sessions are kept longer than that number. While the setting is off, the value is null. Its admin label is "Retention policy", for Claude Tag.

```json
{"type": "integer", "name": "claude_in_slack_session_retention_days", "value": null}
```